Calls to Claude are scattered across many files in a Python app that writes grant proposals for nonprofits. The maintainer wants every call marked with the nonprofit it serves and dreads editing each one by hand whenever a feature is added.

Claude API user profiles provide the marking: each nonprofit has one profile with a `uprof_` ID. In the Anthropic Python SDK, passing `user_profile_id` makes the SDK add the `anthropic-user-profile-id` header:

```python
client = anthropic.Anthropic()

message = client.messages.create(
    model="claude-opus-5-6",
    max_tokens=1024,
    messages=[{"role": "user", "content": "Hello, Claude"}],
    user_profile_id=profile_id,
)
```

The ID should be set in one shared place, such as a gateway or an API client wrapper that all features call. There, `profile_id` is taken from the app's own record of the signed-in nonprofit. It must never come from a value the client sends, because one customer could then send requests under another's profile.